**Does Claude Code's `/plugin` command suggest what to type next? I can never remember the exact names of my plugins.**

It gained that ability in version 2.1.157, which shipped on May 29, 2026. That release added autocomplete for the arguments you type after `/plugin`. The suggestions covered three kinds of value: the subcommands of `/plugin`, the names of plugins you already have installed, and plugins offered by marketplaces that Claude Code knows about. The last group means completion was not limited to what you had installed, because plugins from known marketplaces were suggested too. If no suggestions show up for you, run `claude --version` and check whether your copy is older than 2.1.157.